Every picture that Claude displays from the web comes with a link back to the page where it originated, so a user who wants more detail can follow it. These pictures appear in chats where web search is enabled on a supported model, including Fable 5 and Haiku 4.5. The search engine behind Claude's image results is Bing, and the Microsoft Privacy Statement applies to that image search.